**VectorStoreIndex per filing in the Claude sub-question recipe**

`VectorStoreIndex`, from `llama_index.core`, indexes each filing separately in the Claude Cookbook's SubQuestionQueryEngine recipe (March 1, 2024; Python, LlamaIndex, Claude Opus 5.5). Given the loaded pages of the Lyft and Uber 2021 10-Ks in `lyft_docs` and `uber_docs`, `from_documents` receives only the first 100 pages of each. Each index then becomes a query engine with `similarity_top_k=5`.

```python
from llama_index.core import VectorStoreIndex
lyft_index = VectorStoreIndex.from_documents(lyft_docs[:100])
uber_index = VectorStoreIndex.from_documents(uber_docs[:100])
lyft_engine = lyft_index.as_query_engine(similarity_top_k=5)
uber_engine = uber_index.as_query_engine(similarity_top_k=5)
```